**Q: Our Owner is about to create a new connect token for our MCP tunnel in Claude Enterprise. I figured she could create it today and copy it out of the admin page for me next week. Fine?**

That plan won't work, because a new connect token is shown once. The Owner has to capture the value when she creates it under **Connect tokens** on the tunnel's page in claude.ai, and she should send it to you through your secrets manager.

When you receive it, record when it expires. That date matters because the tunnel client reads the connect token at startup and disconnects soon after the token expires. Then switch each install that still uses the old token over to the new one.